# Code review: an admin script moving to Anthropic PHP SDK 1.24.0

The pull request raises the Anthropic PHP SDK from 1.20.0 to 1.24.0 (2026-12-21) and leaves these lines, which read responses decoded into arrays, untouched:

```php
$sessionId = $event['data']['id'];   // webhook event about a session
$skillId   = $deleted['id'];         // response to deleting a skill
```

**Line 1.** `data.id` in webhook events was deprecated in 1.21.0 (2026-12-14), which added named resource IDs such as `session_id` to the event data.

**Line 2.** The same release deprecated `id` on delete responses in favor of fields like `skill_id` and `message_batch_id`. Claude Tag delete responses got this treatment in 1.23.0 (2026-12-18) and more delete responses in 1.24.0, so please check the script's other delete calls. Suggested edit:

```php
$sessionId = $event['data']['session_id'];
$skillId   = $deleted['skill_id'];
```

**Plugin setup.** The script calls the beta `set` method to write a plugin's installation setting. Since 1.21.0, which brought plugins and plugin marketplaces out of beta, that method is `update`. The test expecting the `ce-plugins-2026-09-01` header should go, as the beta methods stopped sending it and the API does not need it. The `organization_member` target variant is gone. Imports need fixing for the error and details types of `plugin_name_taken`, `registration_pending`, `scan_failed`, `scan_pending`, `skill_name_taken` and `unsupported_charset`, which lost the Beta prefix and the beta namespace.

**Planned key cleanup (blocking).** The description proposes deleting Admin API keys. That ability appeared in 1.21.0 with reading, updating and listing them, `key_type`, and filtering the API key list by type and principal. Version 1.24.0 removed the delete endpoint, so please drop this plan.